**Q: I want to try a different system prompt for a single Bedrock session. Do I have to edit the agent and then change it back?**

There's no need to touch the agent. When you create a Claude Managed Agents session on Amazon Bedrock (`POST /anthropic/v1/sessions`, beta API), send `agent` as an object with `type: "agent_with_overrides"` and the agent's `id`. It can override `mcp_servers`, `model`, `skills`, `system` and `tools`. Each field you provide replaces the agent's value for that session only, and the agent resource stays unchanged.

```json
{
  "agent": {
    "type": "agent_with_overrides",
    "id": "<agent ID>",
    "version": 2,
    "system": "Answer in one paragraph."
  },
  "environment_id": "<sandbox ARN>"
}
```

The `version` field is optional and picks a specific agent version. Omit it or send null to use the latest version.